Headquarters at a shipbuilding group issued one admin key for all Claude automation. A developer plans to use it to roll out a welding-checklist plugin that lives in the yard's own organization, one of several linked Claude Enterprise organizations.

That key will not do for the write steps. The Plugins API scope `write:plugins` acts only on the organization in which its key was created, so installation settings must be changed with a key created in the organization holding the plugin. There are two ways to arrange it:

- Create one Enterprise Admin API key in the yard's organization with both `write:plugins` and `read:rbac_groups`, the scope needed for `GET /v1/organizations/rbac_groups`.
- Do the group lookup with one key, and use a second key created in the yard's organization for the writes.

Claude Console organizations and organizations with HIPAA readiness enabled have no access to this API.